# Decision Guide: Disable or Revoke a Claude API Key?

The Claude API's organization endpoints under `/v1/organizations/api_keys` offer six operations on API keys: list, retrieve, update, enable, disable and revoke. Two of them, disable and revoke, switch a key off. The choice between them depends on whether the key may be needed again.

**The key might be used again later.** Disable it. Disabling turns the key off until it is enabled again:

```
POST /v1/organizations/api_keys/{api_key_id}/disable
```

When the key is wanted once more, the Enable API Key endpoint turns the disabled key back on:

```
POST /v1/organizations/api_keys/{api_key_id}/enable
```

**The key should never work again.** Revoke it. Revoking turns the key off for good, and the action can't be undone:

```
POST /v1/organizations/api_keys/{api_key_id}/revoke
```

**It is unclear whether the key is still needed.** Disabling leaves a way back through the enable endpoint, while revoking leaves none, so disabling is the option that keeps the decision open.

**The aim is only to see or create one's own keys.** None of these three calls does that. A person who wants to view or create their own API keys goes to the API keys page in the Claude Console. The Admin API's Retrieve API Key endpoint serves a different purpose: it is intended for programmatic key management.

| Goal | Route | Reversible? |
|---|---|---|
| Switch a key off for now | `/disable` | Yes, with `/enable` |
| Switch a key off permanently | `/revoke` | No |
| View or create one's own keys | Claude Console, API keys page | Not applicable |